Parts of a conversation that get moved out of Claude's working context in Claude for M365 can include document content. Current add-in versions hold them in memory and, when the conversation is saved, alongside it. Earlier versions additionally kept them in an IndexedDB database shared by anyone reaching the same store on the device profile. In current versions that database receives nothing but the time of the last sign-out or account switch. Its name is `claude-office-snipped-results`.